**Addresses an IP allowlist often misses**

An IP allowlist (beta) makes covered endpoints reject requests from unlisted addresses, and for Claude Managed Agents (beta) it works only on the first-party Claude API. Three groups of addresses are easy to miss. Servers that send tool results or approvals must be listed, or sessions waiting for them stay paused. Self-hosted sandbox workers and the sandboxes they launch must be listed, or sessions can stay queued or stop making progress. People and scripts that stop agents must be listed, or they cannot interrupt a session and it keeps running.